**A conversation about a team directory page**

Priya was building an internal page that shows who is in each Claude Enterprise (claude.ai) group, and she asked Tom which Admin API scope to request.

"Does the page edit anything?" Tom asked. It did not. "Then `read:rbac_groups` on an Enterprise Admin API key is enough. It covers fetching a group and listing its members under `/v1/organizations/rbac_groups`. You would need `write:rbac_groups` only to create, rename or delete groups, or to add and remove people. A key with the read-only `read:org_audit` scope can make those `GET` calls too."

She showed him her draft, written with the Anthropic Python SDK:

```python
client = anthropic.Anthropic()
group_id = "rbac_group_01UvWxYzAbCdEfGhIjKlMn"

group = client.beta.organization.rbac_groups.retrieve(group_id)
print(group.name, group.source_type)

members = client.beta.organization.rbac_groups.members.list(group_id, limit=100)
for member in members:
    print(member.user_id, member.email)
```

Tom suggested displaying `source_type`. The lookup, `GET /v1/organizations/rbac_groups/{rbac_group_id}`, reports `direct` for a group that the API can modify and `scim` for one that it can only read because the identity provider owns it.

Priya had one puzzle left. While testing `GET /v1/organizations/rbac_groups/{rbac_group_id}/members` directly, she had received a `data` array shorter than her `limit`, with `has_more` set to `true`.

"That is expected," Tom said. "The endpoint returns only people who currently belong to one of the enterprise's organizations, so a page can come up short with more still to follow. Go by `has_more` and `next_page`, never by the count. Members also arrive oldest first, so sort them yourself if you want the page alphabetical."